Token renewal needs somewhere to write, and a call made inside Claude Code's Bash sandbox can't save the renewed OAuth token of an `ant auth login` profile. The user may end up repeating the sign-in for the Anthropic CLI. The workaround depends on timing: after the `expires` time shown by `ant auth status` is in the past, one `ant` command should run unsandboxed before any others. Typing `! ant models list` does this, since `!` takes the command out of the sandbox.